**Preserved thinking: supported models and status**

Preserved thinking lets Claude keep its earlier thinking from request to request, provided that the system prompt, tools, and messages before that thinking stay as they were sent. Updates are therefore appended to the end of the conversation and left there. The feature and this append-only pattern are stable, and they are supported on nine models:

- `claude-fable-5-2` and `claude-fable-5-1`
- `claude-mythos-5-2` and `claude-mythos-5-1`
- `claude-opus-5-6` and `claude-opus-5-5`
- `claude-sonnet-5-6` and `claude-sonnet-5-5`
- `claude-haiku-5-5`

Editing earlier content on any of these models can invalidate the thinking after it and lead to a 400 error.